# Building a mock server for Claude streaming: which payloads to record

A front-end team wants to develop offline against a fake Claude Messages API stream. The mock needs realistic server-sent events, and four kinds deserve their own fixtures. The first three are `content_block_delta` events, in which `index` identifies the `content` block that the `delta` changes.

**Text.** Split words across events, as the real stream can:

```sse
event: content_block_delta
data: {"type": "content_block_delta","index": 0,"delta": {"type": "text_delta", "text": "ello frien"}}
```

**Tool arguments.** A `tool_use` block, Claude's request to call a tool, receives its `input` through `input_json_delta`. Each `partial_json` is a piece of a JSON string, for example `"{\"location\": \"San Fra"`, which keeps granularity as fine as possible. The fixture should confirm that the client joins the pieces, parses them at `content_block_stop`, and ends up with an object, which is what `tool_use.input` always is.

**Thinking.** Send `thinking_delta` events for the block's `thinking` text, and place one `signature_delta` directly ahead of `content_block_stop`:

```sse
event: content_block_delta
data: {"type": "content_block_delta", "index": 0, "delta": {"type": "signature_delta", "signature": "EqQBCgIYAhIM1gbcDa9GJwZA2b3hGgxBdjrkzLoky3dl1pkiMOYds..."}}
```

The API relies on that signature to verify the integrity of the thinking block, so the client must not mix it into displayed text.

**Overload.** Cut one fixture short with the error that heavy usage might trigger:

```sse
event: error
data: {"type": "error", "error": {"type": "overloaded_error", "message": "Overloaded"}}
```

Outside streaming, `overloaded_error` normally maps to HTTP 529. A mock that returns only that status would miss the case where the error arrives inside the event stream.